**Unexpected `connection_status` and `last_revoked_reason.type` values**

`connection_status` and `last_revoked_reason.type` are values that code reads when checking whether a Linked billing customer is linked, using `GET /v1/user_profiles/{id}` in Claude Platform OAuth (beta). Each has a fallback rule. A `connection_status` of `null`, or one whose `type` the code doesn't recognize, should be treated as unknown. A `last_revoked_reason.type` that the code doesn't recognize should be treated as `other`.